**Session persistence: what one bash process remembers**

Session persistence means that an application runs every command from the Claude API bash tool (`bash_20250124`) in the same long-lived bash process. The working directory and environment variables therefore survive from one command to the next. In this Python list of commands, the directory change made by the first entry is still in effect for the third, which runs in `/tmp`:

```python
commands = [
    "cd /tmp",
    "echo 'Hello' > test.txt",
    "cat test.txt",  # The session is still in /tmp
]
```